**My Claude API token exchange from a self-managed cluster is failing, and I have ten minutes. What's the likeliest culprit on the Kubernetes end?**

Start with the signing keys. A JWKS key mismatch is the most common Kubernetes-side reason that a Workload Identity Federation (WIF) exchange fails. The JWKS is the key set Anthropic uses to validate your pods' token signatures.

If your federation issuer uses `inline` mode, where the keys were pasted in, fetch them again:

```bash
kubectl get --raw /openid/v1/jwks
```

Update the issuer with the contents of the returned `keys` array, leaving off the `{"keys": [...]}` wrapper. With inline keys, that update is your responsibility whenever the cluster rotates its signing key, and exchanges fail with a signature error until it's done. The Claude Console's authentication history page shows the deny reason.